Message batches, the groups of requests submitted through the Message Batches API on Claude Platform, process asynchronously, and batches that contain PDFs are no exception. In the Python SDK, calling `client.messages.batches.create` submits the work. The developer afterwards checks the batch's progress and retrieves Claude's results once processing has ended.